**Validation of my marketplace fails with a "Duplicate plugin name" and a "Path contains" message. What do I change?**

Those are two separate errors from `claude plugin validate` on a Claude Code plugin marketplace.

`Duplicate plugin name "<name>" found in marketplace` means two entries share a `name`. Give every plugin a unique one.

`Path contains "..": <path>`, reported under `plugins[N].source`, means that the entry at index `N` has a source path with `..` segments. Rewrite it relative to the marketplace root without `..`, in the form `./plugins/my-plugin`.

After each fix, run `claude plugin validate .` from the marketplace directory again until it prints no errors.